**Showing an agent's version history**

Franchise owners of a bakery chain can open a portal page that lists the ordering agents by store. The developer adds a history tab for each agent, and it fails to load. The portal's role was allowed only `ListAgents`, which seemed right because the tab displays a list.

Claude Platform on AWS files an agent's versions under reading that agent. The IAM mapping is:

| IAM action | Routes |
| --- | --- |
| `ListAgents` | `GET /v1/agents` |
| `GetAgent` | `GET /v1/agents/{id}`, `GET /v1/agents/{id}/versions` |

`ListAgents` covers the top-level collection and nothing beneath an agent's ID. Allowing `aws-external-anthropic:GetAgent` fixes the history tab and, in the same step, authorizes the detail view of one agent. The portal keeps `aws-external-anthropic:ListAgents` for its index page, so the finished policy holds both actions.